**Creating the object that links an MCP App's UI to its host**

Before the interface of an MCP App (an interactive UI for a Model Context Protocol server) can receive tool results or call tools, its TypeScript code needs an object that handles UI-to-host communication. That object is created with a name, such as `"Get Time App"`, and a version, such as `"1.0.0"`. It is an instance of the `App` class, and the package to import it from is `@modelcontextprotocol/ext-apps`.

```typescript
// src/mcp-app.ts
import { App } from "@modelcontextprotocol/ext-apps";

const app = new App({ name: "Get Time App", version: "1.0.0" });
app.connect();
```